Removing a model from every picker in a Claude Enterprise organization, even for Owners and Admins, takes disabling it at the organization level. Limiting a model to certain people takes custom roles: members on Custom roles receive only a subset of what the org has enabled, and no role can bring back a model that is disabled org-wide. Together these two levels form model access restrictions, which aren't yet supported in Claude in Chrome or Claude Security.